On some platforms, the only listed way to limit the sites Claude's `web_search` and `web_fetch` tools reach is a Messages API request carrying `allowed_domains` or `blocked_domains` on the tool. There the feature, called web domain restrictions, is Available and works with all models, while no Managed Agents support appears in its availability listing. The two platforms in this group are Claude Models on Google Cloud (Google managed) and Microsoft Foundry.